**Q: I assumed the Anthropic Python and TypeScript SDKs have identical exception hierarchies, so my shared style guide says "fall back to `APIStatusError`" for both. Anything wrong with that?**

Half of it is wrong. Of those two SDKs, only Python has `APIStatusError`. The base class that Python and TypeScript have in common is `APIError`, written `anthropic.APIError` in Python and `Anthropic.APIError` in TypeScript.

Split the rule by language. For Claude API calls in Python, `anthropic.APIStatusError` is the fallback for any non-2xx HTTP response that a more specific clause has not handled. In TypeScript, the final check is against `Anthropic.APIError`. The status-specific names, such as `NotFoundError` for 404 and `RateLimitError` for 429, do match across the two languages, so that part of your guide can stay shared.